Can one person be a member of two Claude for Government organizations at once, for example one for a bureau and another for a program? No. Organizations are the groups that share seats and policies inside an agency's tenant (its overall deployment), and the rule for users is a single organization at a time. Simultaneous membership in two or more never occurs.